**Letting the operating system handle Entra ID sign-in**

An engineering consultancy uses Microsoft Entra ID, and its administrator, Femi, wants Claude Desktop's sign-in to a managed MCP server (a remote server added by an administrator) to go through the operating system rather than a browser tab. The OS identity broker is the option for this. In the server's `managedMcpServers` entry in an MDM or bootstrap configuration, he sets `oauth.authFlow` to `broker` and supplies `tenantId`, `clientId` and `scope`.

Femi considers deleting the redirect URI, `http://127.0.0.1:53280/callback` by default, from the app registration, but it has to stay. A device without the broker falls back to the browser, which needs it.

The setting supports commercial tenants and Microsoft 365 GCC tenants only. It doesn't work with GCC High or DoD tenants. Femi's firm has a commercial tenant, so it qualifies.